**Q: Zoho Projects plugin for Claude: which portal tools?**

There are two, getAllPortals and getPortalDetails. They appear first in the list of MCP tools (named operations that Claude can call) on the plugin's Claude marketplace listing. Both names begin with "get", and the listing shows no tool for creating or updating a portal. That makes portals the smallest group among the plugin's 24 tools and the only one without create and update tools, since projects, task lists, tasks and phases each have both. Two further tools carry "Portal" in their names, getTaskListsByPortal and getTasksByPortal, but they belong with the task list and task tools.